At a small publishing house, two editors each assumed the other had signed off on a cover, and the book went to print with the wrong subtitle. The managing editor wants a table that settles who does what at every stage. The `/process-doc` command in Anthropic's Operations plugin includes one in its template for a standard operating procedure (SOP): the RACI matrix. Each process step is a row, and four columns assign the roles.

```markdown
| Step | Responsible | Accountable | Consulted | Informed |
|---|---|---|---|---|
| [Step] | [Who does it] | [Who owns it] | [Who to ask] | [Who to tell] |
```

Responsible is who does the step, and Accountable is who owns it. Consulted is who to ask, and Informed is who to tell. Cover sign-off would get its own row with all four filled in.